`ANTHROPIC_WORK_SECRET` is the variable that the self-hosted sandbox instructions set when they forward a work item's secret, the credential valid for one session. For a production worker on a self-hosted Claude Managed Agents server, a file does that job instead. One sequence that works:

1. Pipe the secret to the container's standard input.
2. Have the container write it to a file that only its user can read, before it starts the worker.
3. Set `ANTHROPIC_WORK_SECRET_FILE` to the file's path.